A vending-machine restocking agent on Claude Sonnet 5.5 holds day-long conversations with route drivers. At noon the team rewords the description of `plan_refill`, and `inline-tools-2026-09-15`, the beta that sends a changed definition by value, is not available to them.

Editing the tool in place breaks preserved thinking, where each `thinking` block's `signature` records the `tools` in force when it was produced. Two approaches avoid that.

The simpler and recommended one freezes each tool's text for the life of the conversation and replays it. Open conversations keep the morning wording, which is stale but valid.

The strictly append-only one uses `mid-conversation-tool-changes-2026-07-01`:

1. Declare the revision under a new name, such as `plan_refill_v2`, with `defer_loading: true`.
2. Announce it with `tool_addition`.
3. Withdraw `plan_refill` with `tool_removal`.

The new name is needed because `tool_addition` is by reference.